`epicId` and `parentId` are the two optional fields that give issues a hierarchy in the build plan for Canopy, a JIRA-like app specified in Anthropic's archived riv2025-long-horizon-coding-agent-demo repository. The first links a Story, Task or Bug to its parent epic, and the second links a Sub-task to its parent issue. Other fields cover planning: the optional `sprintId` places the issue in a sprint, `sortOrder` supports manual ordering within columns or the backlog, and the optional `timeEstimate` and `timeSpent` are numbers of minutes.